The incident scenario in Anthropic's "Ship Your First Managed Agent" workshop is fictional and built from mock data. Three pages fire, but they trace back to only two root causes, and a decoy of errors that fix themselves is mixed in. Evidence sits in two places. `app.log` holds 74,000 lines of JSON logs that the agents grep in their sandbox. `metrics.json`, `deploys.json` and `diffs/` are what the custom tools return, and the handlers for those tools run on the user's machine, not in the cloud.